The `vsql-extension-builder` workflow in the VillageSQL Skills plugin for Claude handles a range of tasks while building a VillageSQL (MySQL) extension. It generates a scaffold from GitHub templates, sets up the CMake build configuration and executes tests automatically. For review, it runs three code-review agents in parallel, named Reuse, Quality and Efficiency, and it performs a CTO critic checklist audit.